**Which global ignore file does Claude Code edit?**

*I manage my dotfiles carefully. Claude Code supposedly adds an ignore pattern for its local settings file to a global git file. Which path, exactly?*

The pattern is `**/.claude/settings.local.json`, and Claude Code adds it the first time it writes `.claude/settings.local.json` in a git repository that doesn't already ignore the file. The destination depends on your git and shell configuration:

1. If your global git config sets `core.excludesFile` to an absolute path or a path starting with `~`, Claude Code uses that file.
2. Otherwise, it uses `$XDG_CONFIG_HOME/git/ignore`.
3. In that second case, if `XDG_CONFIG_HOME` is unset, the file is `~/.config/git/ignore`.

Check your global `core.excludesFile` value first, since it determines whether either fallback path is used.